"Your grader is wrong" is the whole comment that a contractor left on the test suite for an invoice-extraction tool built on the Claude API. The owner cannot tell what to change or whether it matters.

A useful finding in an eval audit (a review of whether the test cases, harness and scoring are sound) has three parts: what was observed, why it might matter, and one concrete change. It is worded as an observation or suggestion, with openings such as "something worth looking at is..." or "you might consider...".

The contractor's second attempt follows that shape: "The grader compares totals as raw strings. That could mark a correct amount wrong when only the formatting differs. You might consider normalising both values before comparing." The decision then rests with the owner, who may know a reason for the original choice.